**Reaching the file behind a Zoom recording link**

Getting a Zoom recording can take more than one hop, since the download URL may send the client on to another location. Each common client has a setting for following that hop: `curl -L`, `redirect: 'follow'` in Node.js `fetch`, and `allow_redirects=True` in Python:

```python
response = requests.get(
    download_url,
    headers={'Authorization': f'Bearer {access_token}'},
    allow_redirects=True,
    stream=True
)
```

Both `fetch` and `requests` already behave this way by default. The responses involved are HTTP 301/302 redirects, and the partner-built Zoom plugin's API Architecture guide says they must always be followed.